`contact_center:read:agent_report:admin` is an OAuth scope shared by four Zoom Contact Center endpoints in the Legacy Reports group, according to the granular scopes reference in the Zoom plugin, a partner-built Claude plugin in Anthropic's knowledge-work-plugins repository. The endpoints it covers are List historical queue's agents reports, List agent leg reports, List agent's time sheet reports and List historical agent reports by queue.